**Q: My RAG app finds passages that mean the same thing as the question, but I also want exact terms to count. Do I have to pick between embeddings and keyword search?**

You don't have to choose. A multi-index pipeline, also called a hybrid RAG (retrieval-augmented generation) pipeline, runs both kinds of search and joins them into one unified search step. Semantic search uses vector embeddings to match on meaning, and lexical search uses BM25 to match exact keywords. Claude Academy's course on Claude with Google Cloud's Vertex AI builds this design: the user's question goes through both searches in parallel, and their results are merged. Pairing semantic understanding with exact keyword matching gives more accurate results, and retrieval that is more robust across a wider range of query types than either method achieves alone.